**Neither responder waits for the other to begin**

Two jobs start at once when an MCP tunnel in Claude Enterprise is compromised: archiving the tunnel and saving the logs. Log saving, along with every command in each cluster and host, belongs to whoever operates the stack. That engineer then pauses, since later steps apply only to a tunnel that has been archived, apart from the check of each tunnel. Archiving, and every other step marked for the Owner, falls to someone with the Owner or Primary Owner role.